Full web search results can still show up in a Claude API response after a developer has asked to exclude them, and this is expected. Either Claude called search directly, or the code execution call that ran the search paused without finishing. In both cases the content is returned intact so it can be passed back on the following request. That holds whichever value, `"full"` or `"excluded"`, is given to `response_inclusion` on `web_search_20260318` or later.